**When a Claude Desktop configuration stops loading because of a URL password**

A managed configuration that fails to load after an update may contain a URL with a user name and password in it, such as `https://user:password@host…`. Claude Desktop started rejecting such values in its URL settings with v1.32352.0 (2026-08-17), a breaking change, and loading keeps failing until the credentials come out of the URL. The replacement sends authentication as headers and needs v1.32885.1 or later: use `bootstrapHeaders` for bootstrap request headers or `bootstrapHeadersHelper` for a helper script.